`tool_result` dictionaries carry tool output back to the Claude API after a thinking-enabled response. Code using the Anthropic Python SDK builds one for every `tool_use` block in `response.content`, copying `block.id` into `tool_use_id`. The second `client.messages.create` call orders `messages` as the original user message, the unchanged assistant content (which keeps any `thinking` blocks), and a user message holding the results.

```python
# response: first reply, made with thinking on and a weather tool
tool_results = [
    {
        "type": "tool_result",
        "tool_use_id": block.id,
        "content": "Current temperature: 72°F",
    }
    for block in response.content
    if block.type == "tool_use"
]

messages = [
    {"role": "user", "content": "What's the weather in Paris?"},
    {"role": "assistant", "content": response.content},
    {"role": "user", "content": tool_results},
]
```